**Q: The `alwaysLoad` example I saw for Claude Code used `"type": "http"`, so I assumed it only works for HTTP MCP servers. Mine isn't HTTP. Am I out of luck?**

You can use it. The `alwaysLoad` field is available on all MCP server types in Claude Code, and HTTP is only what that example happened to use. Add `"alwaysLoad": true` to your server's configuration and its tools load into context, visible to Claude without a tool search step, regardless of the `ENABLE_TOOL_SEARCH` setting. The usual caution applies to every server type: each tool loaded upfront consumes context your conversation could have used, so limit it to a small set of tools Claude needs on every turn.